**Go: `ClaudeProjectID` is an empty string throughout**

*My nil check never fires, but the field holds nothing useful either. Does the Go SDK drop project IDs from Usage and Cost Analytics API reports?*

Nothing is being dropped. An empty `""` is how Go represents a `null` project ID, and the field is `null` on every row unless the request groups by it. Add the project dimension, `claude_project_id`, to the request's grouping to get IDs back.

Other languages show the same empty state differently: `None` in Python, `nil` in Ruby and `Optional.empty()` in Java. The field name varies as well, with `claudeProjectId` in Java, `claudeProjectID` in PHP and `ClaudeProjectID` in both C# and Go. Grouping by project is a beta feature that uses the header `analytics-usage-cost-2026-08-24`.